Before tax season, an accounting-software team wants a script that gives its production workspace more throughput and also lifts the company-wide ceiling. Claude Platform's Rate Limits API handles the first half only.

For a workspace, the Set Workspace Rate Limits endpoint sets or clears overrides for one rate limit group per request: a `POST` to `/v1/organizations/workspaces/{workspace_id}/rate_limits/{rate_limit_id}` with Admin API credentials. The change takes effect within about an hour, and until then the previous values still limit requests. The script should run well ahead of the rush. Setting workspace limits isn't available on Claude Platform on AWS.

For the organization, the API can't update limits; higher ones must be requested. This matters to the plan because the lower of the workspace override and the organization-level limit applies, so an override can't take production past the company ceiling.